Mei manages a small team of analysts and has a complaint about automated reports: each one seems to start from nothing. Looking at Anthropic's Research Desk workshop sample for Claude Managed Agents, she asks whether its weekly run knows what earlier runs learned.

The weekly memo prompt, `research-desk/prompts/memo_task.md` in anthropics/cwc-workshops, handles this in its second step. The agent is told to read the desk memory under `/companies/` before it checks for new filings. Desk memory is the shared memory store where the desk's analysts write what they learn.

The prompt gives two purposes for the reading: "to see what the desk already knows and which filing each note covers." The second matters for the next step, which asks whether a new 10-K or 10-Q has been filed since the desk's note on each company. The existing notes supply the baseline for that comparison.